In a pull request for a recipe-scaling app sold to restaurant groups, a reviewer notices that one beta flag was added to every outgoing Claude call. The change was meant to let the groups pay for their own usage, and the reviewer asks whether all traffic needs the flag.

It doesn't. The feature is Linked billing, which lets customers pay for a product's Claude usage through their own Claude organization. It is in beta on the Claude API, and its beta header is `user-profiles-billing-2026-10-01`. That header is required only when a request sends `billing_policy`, the body field that decides who pays.

A request that bills a restaurant group sets `bill_to` to `user_profile` in `billing_policy`, so it needs the header. One that sets `bill_to` to `self` still sends the field and needs the header too. A request with no `billing_policy` can go without it, and the developer pays.